Claude Managed Agents, whose Agents, Sessions, and Environments APIs are in beta on the Claude API, is not limited to the first-party Claude API. Three cloud platforms also offer it: Amazon Bedrock, Claude Platform on AWS, and Claude Models on Google Cloud (Anthropic managed). Note the Google Cloud variant, since the listed platform is the Anthropic managed one. Feature availability across platforms varies, and the Features overview in Anthropic's documentation covers it.